Handing a conversation to a different Claude model after a safety classifier refusal usually comes with a loss: the new model can't read how the original one reasoned. An app that depends on that reasoning to continue a multi-step task shouldn't assume it survives the switch. On Claude Platform this earlier reasoning is called thinking, and it is usually unreadable to the fallback model.